**PagerDuty Pre-Commit Risk Score**

PagerDuty Pre-Commit Risk Score is a plugin that PagerDuty made and that appears in the claude.com plugin marketplace. Its job is to take a pre-commit diff, meaning code changes that have not been committed yet, and score it against the incident history recorded in PagerDuty. The result surfaces deployment risk before the code ships. A PagerDuty API key is required to use the plugin.